**Compiler can't find `flush` when I print streamed text**

*Hi all! I'm building a story generator with the Claude API Rust SDK and want the words to show up as they come in. I added a flush on stdout after printing, but I think I'm missing an import. What's the full pattern?*

Import `std::io::Write`. Then, for each text delta (a new piece of the reply), call `print!("{text}")` followed by `std::io::stdout().flush()?`:

```rust
use std::io::Write;

let mut stream = client.messages().create_stream(params).accumulate().await?;
while let Some(event) = stream.try_next().await? {
    if let Some(text) = event.text_delta() {
        print!("{text}");
        std::io::stdout().flush()?;
    }
}
```

Both calls sit inside the `if let` block, so the flush happens once per piece of text and the story appears as it arrives.